A nonprofit's admin form for its grant-writing plugin fetches the plugin, lets a user edit the description and pick a build, then posts the whole object back. Every save is rejected with `400`.

In the Claude Enterprise Plugins API, `POST /v1/organizations/plugins/{plugin_id}` does one job: it chooses the version that members are served. Its only updatable field is `served_version_id`, which is also required, so the form should send this shape and nothing else:

```json
{"served_version_id": "pluginver_..."}
```

A `400` results when the field is missing or `null`, when any other field is present, when the value lacks the `pluginver_` prefix, or when the value is `latest`. A correctly prefixed ID that is not a version of this plugin returns `404`. Valid IDs come from `GET /v1/organizations/plugins/{plugin_id}/versions`.